**Q: Do the Anthropic SDKs have real types for Managed Agents dynamic workflows, or am I passing untyped dicts around? I'm on Python and my teammate uses TypeScript.**

There are real types, starting with the SDK release that adds dynamic workflows (the Claude Managed Agents beta feature in which an agent writes a workflow and runs many agents through it). The `multiagent_20261001` configuration block is typed as `BetaManagedAgentsMultiagent20261001Params`, and that name is the same in Python and TypeScript. The same release has types for every `workflow_run.*` event.

For Python, you need version 1.13.0 or later. If the types are missing from your install, the SDK is older than that release, and upgrading is the first fix. Once you are on a release that has them, use the SDK's own types for both the block and the events.